**The `--disallowedTools` flag for disabling a Claude Code subagent**

`--disallowedTools` is a Claude Code CLI flag that can disable a specific subagent. Pass it a rule of the form `Agent(subagent-name)`, where the name matches the subagent's name field. It is an alternative to adding the same rule to the `permissions.deny` array in settings. The following command disables Explore, the built-in subagent for searching and analyzing codebases:

```bash
claude --disallowedTools "Agent(Explore)"
```